**Agent listing after backgrounding a session (Claude Code v2.1.260)**

The agent listing that a user's other Claude Code sessions see was corrected in v2.1.260 for conversations moved to the background. After the move, the listing showed the conversation once, as its background session, and messages from those sessions no longer reached the terminal it had been moved from. Earlier, that terminal could remain listed as a second interactive session under the conversation's name, and any session that had messaged the conversation before the move went on delivering there. Background sessions are managed in agent view (`claude agents`), which is in research preview.